A developer at a live-cooking-class company wants usage counted while classes are under way, with Zoom notifying her server whenever something changes in a call. She needs to know which notifications to listen for.

Method 2 of the Zoom plugin's minutes-calculation guide (`anthropics/knowledge-work-plugins`) is real-time webhook tracking for Zoom Video SDK. An Express handler on POST `/webhook` switches on four events and replies with HTTP 200:

```javascript
app.post('/webhook', express.json(), (req, res) => {
  const { event, payload } = req.body;

  switch (event) {
    case 'session.started':
      handleSessionStarted(payload);
      break;
    case 'session.ended':
      handleSessionEnded(payload);
      break;
    case 'session.participant_joined':
      handleParticipantJoined(payload);
      break;
    case 'session.participant_left':
      handleParticipantLeft(payload);
      break;
  }

  res.status(200).send();
});
```

`session.started` and `session.ended` mark the bounds of a session. `session.participant_joined` and `session.participant_left` supply the join and leave times from which each person's minutes are calculated. The 200 reply sits after the switch, so an event outside these four receives it too.